A wedding planner's tool produces seating spreadsheets over several requests. Its Python loop overwrites the saved sandbox ID after each reply, and when one reply comes back without an ID, the variable is emptied and earlier files vanish.

With the Claude API's code execution tool, a response's `container` identifies the sandbox that holds those files. Some later responses have no `container`, and that is no reason to drop the stored ID. A manual loop updates the ID only when a new one arrives and keeps sending the last one it received. A resumed turn sent without it runs in a new container.

The planner also uses Skills, which changes the shape of the parameter: the ID goes inside an object next to the Skills list.

```python
if response.container:
    container_id = response.container.id

container = container_id                            # without Skills
container = {"id": container_id, "skills": skills}  # with Skills
```